**Q: I've shipped several MCP servers with tools only. When is defining prompts worth the effort?**

They are particularly useful for complex workflows where the AI must receive properly structured instructions every time. A Model Context Protocol (MCP) prompt, a server-defined set of user and assistant messages, is reusable and parameterized. The instructions stay consistent across requests, while variables let each client customize the parts that change. Take a `format_document` prompt with a `doc_id` parameter: one request passes `{"doc_id": "plan.md"}`, another passes `{"doc_id": "spec.txt"}`, and both receive the same formatting instructions applied to a different document ID. In a Python server you define such a prompt with `@mcp.prompt`, and clients can request it at any time.